Schema design, architecture planning, code review, and tool development are four tasks for which one Claude marketplace plugin supplies specialized agents, according to that plugin's listing. A developer who is building an AI agent with the Atomic Agents framework and wants help planning its architecture or reviewing its code can look to this plugin, which is itself called Atomic Agents.